**Where should the new archive live, and does umask matter?**

*Question:* Beginner here. For a Docker Compose upgrade of self-hosted Claude Managed Agents, can I unpack the release in a scratch folder and remove it afterward? My account also has a locked-down umask, if that's relevant.

**Answer:** A scratch folder is the wrong place. The new stack runs from the location where you put the archive, so choose a permanent directory.

Your umask, the shell setting that restricts the permissions of newly created files, is relevant too. If it's stricter than `022`, the new stack doesn't start. Change it before you extract the archive:

```bash
umask 022
```